A cloud development environment gives its tenants a Claude assistant. One tenant, a malware-research lab, writes in to say that Anthropic approved it for the Cyber Verification Program and that it wants to use the program there. A product manager suggests advertising the approval as a feature for all tenants.

That suggestion doesn't work. An end customer's approval for an Anthropic program belongs to that customer, not to the platform it connects through, so the approval stays with the lab.

Serving the lab also brings a requirement on Claude Platform. User profiles, which let Anthropic distinguish one end customer's requests from others under the same organization, are required for end customers who use an Anthropic program through a platform. The developers create a profile for the lab with `POST /v1/user_profiles` and send the resulting `uprof_` ID on every Claude API request made for it.